`activity-search` is the tours and activities component of Amadeus Travel Builder, a Claude plugin made by Amadeus. It is for writing application code that calls the Amadeus Travel Builder APIs. Its marketplace listing says this covers top activities at a destination as well as smart product recommendations, which can be filtered by criteria such as traveler type, interests and price.